# A tool that works in the terminal but not in chat

Yuki has spent an afternoon reading logs. Her Claude plugin's tools work in Claude Code, yet in a claude.ai chat they never appear, and no error shows.

Her plugin uses a local MCP server, one the app starts as a command. That kind of server loads in Claude Code and in Cowork sessions running on the person's computer, while chat ignores it. Chat not starting it is the surface behaving as designed, so there is no bug to find.

Whenever a component is present on one Claude surface and missing on another, the first step is to compare it with what each app loads, and debug only afterward. A remote MCP server referenced by URL in `.mcp.json` does appear in chat under **Connectors** and works once the user adds or connects it.